**When to write Claude's response into the history**

After a crash, a language-learning app's saved conversation ended with a request from Claude and no answer to it. The Python agent had stored the response first and then failed while pausing for a batch of flashcard audio. With async tools on the Messages API, that pause is a hold: the application leaves Claude's `wait` call unanswered until a running call finishes.

For a response that calls tools, Anthropic's Python example loop uses this order:

1. Hold, or just collect the calls that have finished (`late_results`).
2. Start the new calls and build their answers (`first_results`).
3. Append Claude's response to `messages`, followed by a single `user` message of results.

```python
add_response(response.content)
add_results([*first_results, *late_results])
```

These two helpers append the assistant message and the results message. Since neither runs until the hold is over, an error during the hold leaves no unanswered call in `messages`.